A merchandise planner has a sale coming next month and worries that promoted or seasonal gear will run out. In StockPilot, the simulated outdoor-gear inventory project in Anthropic's anthropics/cwc-workshops repository, the `weekly-report` skill reserves the last part of its template for that concern:

```markdown
## Forecast Risk
SKUs where promo_next_month=1 or is_seasonal=1 and on_hand < 14d cover.
One line each: SKU, reason, recommended action.
```

The Forecast Risk list covers SKUs flagged `promo_next_month=1` or `is_seasonal=1` with on-hand stock under 14 days of cover. Each gets a single line giving the SKU, the reason and the recommended action. Two inputs feed it: the flags in `/mnt/user/data/products.csv` and the days of cover already computed as `on_hand / avg_daily_sales`. Forecast Risk belongs to the weekly format and is dropped from the daily report.